While handling a single message from Claude, Rafael's deployment bot swaps its planning tool for two execution tools. He wants to know whether three separate updates go out, in what order, and at what point in the conversation.

```go
runner.RemoveTools(planTool)
runner.AddTools(deployTool)
runner.AddTools(rollbackTool)
```

The Anthropic Go SDK's tool runner (with the `inline-tools-2026-09-15` beta in `Betas`) batches them. All changes made while handling one message travel together, in the order he made them, as one system message placed right after that turn's tool results. Changes made before the first request are placed after his first message. Delivery waits in two cases: after a `pause_turn` message the changes go one request later, and they also wait when the runner starts by resuming a stopped turn. Changes made after the final message of the run are never sent.